"Based on your Claude chats, cloud Claude Code sessions, and cloud Cowork tasks, not sessions or tasks that run only on your computer." A line like this one tells you which of your activity went into Claude's monthly recap. The possible inputs are recent chats from all your devices, your Claude Code sessions, and Cowork tasks in the cloud. By design, certain activity is skipped, including incognito chats and any Claude Code session or Cowork task that runs only on your computer. You need memory turned on and a Free, Pro, Max, or Ultra plan to see a recap.